**Kept files that look different after a delete**

After removing a finished website job, Aiko, a web designer, opens the saved folder and finds a hidden file under a new name and a link to another file gone.

Both are expected in a Cowork project with threads, which exist when the organization deploys Claude Desktop with its own model provider and has turned on the project coordinator. Deleting a thread from its menu in the project keeps the files that Claude made, in a folder named after the thread. Some files, such as hidden ones, are renamed in the project, and links to other files are left out. The app reports this after the delete.

That notice isn't guaranteed. If one of the thread's files is open in another program, the delete can fail after the files were kept, and then Aiko doesn't get the notice.